**Q: Claude Code mod, button increments `count`, number on screen stays the same. Fix?**

Call `$.ui.invalidate('ui.render')` after changing the data. Claude Code can't see edits to a variable in your module, so this call asks it to draw your render sites (such as your pane) again:

```javascript
Button({
  key: 'more',
  label: 'Add one',
  onPress: () => {
    count += 1
    $.ui.invalidate('ui.render')
  },
})
```

Claude Code then reruns your `ui.render` hook, which reads the new `count`. If the hook draws `Text({ children: ['Count: ' + count] })` beside the button, every press raises the number shown in the pane.